**Q: Halfway through a conversation, my app finishes the editing phase and Claude shouldn't be offered the edit tool anymore. Can I take a tool away at that point?**

You can, with a `tool_removal` block. In the Claude beta Messages API, `BetaRequestToolRemovalBlock` (`type: "tool_removal"`) is a directive placed mid-conversation that withdraws a tool. From that position in the conversation onward, the model is no longer offered it.

The block's `tool` field identifies the target by name. That target can be a single tool or a whole MCP toolset, and it must be something declared in the request's `tools` or defined earlier in `messages`. The reference takes one of three forms: `BetaToolChangeToolReference`, `BetaToolChangeMCPToolReference` or `BetaToolChangeMCPToolsetReference`. An optional `cache_control` field is also accepted.